**Scoping an adoption report before building it**

*Hi all! I've been asked for a company-wide Claude Code adoption report. We're a Claude Enterprise organization, and some groups run Claude Code through Amazon Bedrock. I assumed the Claude Enterprise Analytics API sees everything regardless of route. Does it?*

It doesn't cover that route. The Claude Enterprise Analytics API returns no Claude Code activity for usage that goes through Amazon Bedrock, which is a known limitation. A report built only on this API will omit the Claude Code work those groups do via Bedrock. State that gap in the report, so that readers don't take the absence of activity from those groups to mean they aren't using Claude Code.